**Q: I thought the only way to get tokens faster was to drop to a smaller Claude model. We just got verified for Mythos 5.2 and I'd hate to give it up.**

You can keep it. Fast mode is available for Claude Mythos 5.2 and gives faster output from that same model in Messages API requests. The tradeoff is cost: fast mode is charged at premium pricing, so don't budget those requests at the base rates of $8 input and $40 output per million tokens.

Changing models remains the other route. Claude Mythos 5.2 has a comparative latency rating of Moderate, while Claude Sonnet 5.6 is rated Fast and Claude Haiku 5.5 Fastest. Choose fast mode when you want to stay on Mythos 5.2 and accept the higher price.